The whole task's time is the wait that usually matters in a Claude chat or agent whose user wants the finished result. The `/claude-api latency-optimize` workflow adopts it as the default for this kind of application and presents it as an assumption. The matching metric is time to last token (TTLT), which runs until the full task is finished and includes every model call and tool run.